**Why another plan can't script Claude's Slack configuration**

Managing Claude's Slack channel and workspace settings through an API depends first on the kind of organization: anything other than Claude Enterprise is excluded. An Enterprise team that qualifies is working with a feature still in beta, identified by the header value `experimental-claude-tag-2026-10-21`. That feature is the Claude Tag API.